**Which Canvas buttons begin the Claude for Education integration**

Two clicks in Canvas open the work of linking it to Claude for Education: "+ Developer Key," followed by "+ LTI Key." Both steps happen after going to **Admin -> Developer Keys** while signed in with a Canvas administrator account. The key created this way is the Claude LTI Developer Key, which belongs to the Claude LTI, the LTI 1.3 app for Canvas.